**Who drops `system` and `tools` after the first turn?**

Using Claude's message threads (beta) with raw requests means several chores: adding the `message-threads-2026-08-12` header, creating the thread on the first request, then continuing it with only the messages since the previous response while leaving `system` and `tools` out. An application can hand all of these to the SDK. The component that attaches the header to each threaded request, creates on the opening turn and continues afterward is the SDK thread helper, so the developer never toggles between create and continue by hand.